**Checking which settings are actually in force for an organization**

What administrators configure in the admin console is not always what Anthropic's Compliance API reports as enforced once every policy applies. To read the enforced state, put the organization's UUID in `ORGANIZATION_ID` and send this GET request:

```bash
curl https://api.anthropic.com/v1/compliance/organizations/$ORGANIZATION_ID/settings \
    -H 'anthropic-version: 2026-10-21' \
    -H "Authorization: Bearer $ANTHROPIC_COMPLIANCE_API_KEY"
```

Expect a 404 unless the organization exists and sits inside the hierarchy of the key you send. Role-based limits on individual members do not show up in the result. The operation is named Get effective organization settings.